The deploy finished an hour ago, yet Claude Code keeps reporting on it every few minutes. Backend developer Kofi has pressed `Esc` and `Ctrl+C` several times with no effect.

He started it with `/loop 5m check the deploy`, which makes it a fixed-interval loop: a prompt scheduled on a set cadence within the session. In Claude Code, `Esc` and `Ctrl+C` don't stop that kind of loop, nor any task scheduled by asking Claude directly. The way to end it is to ask Claude to cancel it:

```text
cancel the deploy check loop
```

Had Kofi left it alone, the loop would have ended by itself 30 days after he started it. The keyboard shortcuts apply to self-paced loops, the kind started without an interval, where Claude picks each delay.